Preparing a Linux machine to build against the Zoom Video SDK takes a set of apt packages. The tools are build-essential, gcc and cmake, with libglib2.0-dev and liblzma-dev. The XCB libraries are libxcb-image0, libxcb-keysyms1, libxcb-xfixes0, libxcb-xkb1, libxcb-shape0, libxcb-shm0, libxcb-randr0 and libxcb-xtest0. The remainder are libgbm1, libxtst6, libgl1, libnss3, libasound2 and libpulse0. Headless Linux needs one more package:

```bash
sudo apt install -y pulseaudio
```

This dependency list comes from the `video-sdk/linux` skill of the Zoom plugin in anthropics/knowledge-work-plugins.